The `tool` and `function` message roles are both accepted by the OpenAI SDK compatibility layer for the Claude API, with different field rules. A `tool` message fully supports string `content`, array parts of type `text`, and `tool_call_id`, and its `name` is ignored. A `function` message fully supports string `content`, and its `name` is required even though the value is ignored.